**Q: I assumed `loop.md` was a kind of crontab for Claude Code, with one scheduled job per line. Is that right?**

No. `loop.md` holds a single default prompt for bare `/loop`, and it is not a list of separate scheduled tasks. Its job is to replace the built-in maintenance prompt, which Claude Code otherwise runs when `/loop` gets no prompt, with instructions of your own. You write it in plain Markdown, as in this `.claude/loop.md`:

```markdown
Check the `release/next` PR. If CI is red, pull the failing job log,
diagnose, and push a minimal fix. If new review comments have arrived,
address each one and resolve the thread. If everything is green and
quiet, say so in one line.
```

Claude Code ignores the file whenever you supply a prompt on the command line, as in `/loop check the deploy`.